"That's three research questions. Let's take them one at a time. Which first?" is the sample reply that Anthropic's legal-clinic plugin gives Claude for narrowing an overly broad question with a student. The target is something precise. In place of "eviction defenses", the plugin's example asks about a habitability defense to nonpayment eviction in a given state, whether a broken heater qualifies, and whether written notice from the tenant was required. This framing work is Step 1 of the `research-start` skill.